# Briefing: the gopls-lsp plugin for Go code in Claude Code

**What it is.** Among the plugins in Anthropic's `claude-plugins-official` repository is gopls-lsp, which describes itself as a "Go language server for Claude Code, providing code intelligence, refactoring, and analysis." Those three capabilities are what the plugin offers to someone working on Go code in Claude Code.

**Where it sits.** The repository is the home of Anthropic's own plugins and of the `claude-plugins-official` marketplace for Claude Code. It has two plugin directories. `/plugins` holds internal plugins that Anthropic develops and maintains, while `/external_plugins` holds third-party plugins added before submissions moved to claude.ai/directory/manage, along with Anthropic's channel plugins. The gopls-lsp folder is under `/plugins`, which places it in the first group.

**Which files it covers.** Files ending in `.go` are supported, and that is the only extension the plugin names.

**What its installation instructions ask for.** Two things are required of the user. First, the language server program, gopls, is installed through the Go toolchain from `golang.org/x/tools/gopls`:

```bash
go install golang.org/x/tools/gopls@latest
```

Second, the user's PATH, the list of directories searched when a program is run by name, should include `$GOPATH/bin` (or `$HOME/go/bin`).

**A short example.** A developer whose project is written in `.go` files wants refactoring and analysis support in Claude Code. Following the gopls-lsp instructions, the developer runs the `go install` command shown above and then verifies that either `$GOPATH/bin` or `$HOME/go/bin` appears in the PATH.